Revenue at a children's clothing store has slipped, and its growth manager, Fatima, cannot tell where the trouble starts. The cause could lie in the product listings, the ads, search traffic or the store itself, so one report will not settle it.

For questions like hers, the Windsor.ai for Shopping Feeds plugin for Claude includes `shopping-analyst`, described as a shopping feeds analyst for Windsor.ai. It is meant for multi-step work across Google Merchant Center, Google Ads, Meta Ads, Microsoft Ads (Bing Ads), Google Analytics 4, Google Search Console, Shopify and WooCommerce.

Fatima's investigation crosses several of those eight sources, which is why it suits `shopping-analyst`. The plugin's commands, such as `/feed-issues` and `/product-performance`, each produce one defined report, while `shopping-analyst` is the component intended for work that takes several steps.